Bluesky Posts Skills by Automations.app is a collection of writing skills that Automations.app developed independently for use with Bluesky. Although Bluesky appears in the plugin's name, its listing in the Claude marketplace states that it is "Not affiliated with, sponsored by, or endorsed by Bluesky." Automations.app is the developer, and the skills are its own independent work.